When an event-staffing agency's cleanup tool removes a service login that Claude used from Slack, it should post a confirmation naming what was removed. The developer needs to know which response field to read.

The login is a credential in a Claude Tag Bundle, which holds credentials for outside services. In the Claude Tag API (beta, Claude Enterprise organizations only), the response to a delete holds the deleted credential's ID in `bundle_credential_id`. In Python:

```python
client = anthropic.Anthropic()

deleted = client.beta.organization.claude_tag.bundles.credentials.delete(
    "apc_01SvpyRQK3nN6eH9uhRA7n1q",
    bundle_id="capp_011CZkZjLP1cWxj5EtMmdgbq",
)

print(deleted.bundle_credential_id)
```

Other SDKs spell the field differently: `bundleCredentialId` in Java, `bundleCredentialID` in PHP, and `BundleCredentialID` in C# and Go. The call needs the `write:claude_tag` scope and can't be undone. Read-only credentials are deleted in claude.ai rather than through this call.